A freelance social media manager is preparing a casual skincare review video. Out of habit she fills her image prompts with phrases that ask for higher polish, and she wonders whether to do the same when changing the presenter's angle in a selfie.

For this job the QuickDesign skill's UGC video pipeline (quickdesign plugin, anthropics/claude-plugins-community) says no. The pipeline makes talking-avatar videos and edits their reference images with the model nano-banana-2. It says to strip quality-upgrade words from the edit prompt, naming "photo-realistic", "studio quality" and "8K", because they trigger regeneration of the image.

The right anchor for UGC, according to the pipeline, is this phrase:

```
match the lighting and grain of @Image1
```

`@Image1` is the label that points to the reference image. Her prompt therefore drops the three polish phrases and ties the edit to the look of the original selfie.